**Merging into a progress update**

A progress update, with async tools on the Claude Messages API, is a later `status: "running"` result carrying a call's interim output. If Claude's response to it is left out of `messages` and a newer result arrives, running or final, one block replaces the update. It holds both outputs and the new result's `status`, or the update's output is lost:

```json
{ "type": "tool_result", "tool_use_id": "toolu_04", "status": "running", "content": "Job 9 so far: unit tests passed\nJob 9 so far: API tests passed" }
```

"So far" can remain, because the API tells Claude a late result's `status`.